# Effort as the control for thinking on Claude Opus 5.6

With Claude Opus 5.6, a developer decides how much the model thinks, not whether it thinks. A Messages API request may omit `thinking` (spelled `Thinking` in C# and Go) or set its type to `"adaptive"`. These are the only two valid configurations, and adaptive thinking is active under both.

The amount of thinking follows the effort level. There are five levels, from least to most: `low`, `medium`, `high`, `xhigh` and `max`. A request that names none runs at `medium`. In the Python SDK the level travels in the `output_config` argument of `client.messages.create`, for example `output_config={"effort": "medium"}`.

This changes how token saving is expressed. Claude Opus 5 accepted an explicit off switch:

```python
client.messages.create(
    model="claude-opus-5",
    max_tokens=16000,
    thinking={"type": "disabled"},
    messages=[{"role": "user", "content": "..."}],
)
```

The Claude Opus 5.6 counterpart drops that argument and asks for the lowest level:

```python
client.messages.create(
    model="claude-opus-5-6",
    max_tokens=16000,
    output_config={"effort": "low"},
    messages=[{"role": "user", "content": "..."}],
)
```

Thinking also affects conversations that run over several requests. Responses can contain `thinking` blocks, and an application may send those blocks back as part of the history. When it does, Claude Opus 5.6 expects the earlier turns to be unchanged. An application that rewrites an old message, for instance to correct a typo or shorten a long reply, and then returns the thinking blocks with the altered history can receive a 400 error.